**Q: Need to cap what one agent session costs in dollars. Separately, I'd like Claude to pace itself and not run out of room halfway. Same setting?**

No, Claude Platform has a separate budget feature for each need.

For money, set a session budget. It is a hard spending limit in US dollars on a single session, and spending is measured at public list prices. Watch the unit: in Managed Agents the budget amount is given in cents, so "500" means $5.

For pacing, set a task budget. It is expressed in tokens and tells Claude how many it has for a full agentic loop. Knowing that figure, Claude can plan its work and finish before the budget runs out.